**I have several background subagents going in one Claude Code session and I want all of them stopped. One is sitting on a permission prompt. Do I have to answer it first?**

You don't. `Ctrl+X Ctrl+K` stops every background subagent running in the current session, and Claude Code accepts the shortcut while a background subagent's permission prompt is open. To confirm, press it twice within 3 seconds.

The shortcut has a second effect to know about before you use it: it also turns off artifact auto-replies, and they stay off for the rest of that session.